The lead developer of a mobile banking app runs the whole test suite on every change and wonders whether that habit can survive once coding agents join the team. Sachin Malhotra of Anthropic addressed this in a September 14, 2026 article. He argues that running every test on every change works up to a point but does not scale: CI gates, the automated checks a change must pass, become increasingly long, expensive and untrustworthy. Agents add a second reason. Humans are good at recognizing which test failures do not apply to their change, while agents need more context and direction. Given a specific set of valid tests, agents can self-verify and iterate more effectively. Anthropic's answer was a test selection service that determines which tests run on each change.